**`ANTHROPIC_DEFAULT_*_MODEL_SUPPORTED_CAPABILITIES`**

The `ANTHROPIC_DEFAULT_*_MODEL_SUPPORTED_CAPABILITIES` environment variables declare a model's capabilities to Claude Code, but only under the provider configurations. Those are the setups selected by these variables:

```
CLAUDE_CODE_USE_BEDROCK
CLAUDE_CODE_USE_VERTEX
CLAUDE_CODE_USE_FOUNDRY
CLAUDE_CODE_USE_MANTLE
```

When Claude Code reaches its models through an LLM gateway configured with `ANTHROPIC_BASE_URL`, setting the capability variables changes nothing.